Clearing a Security posture attestation leaves no value and no end date to report, so the matching entry in the Activity Feed of Anthropic's Compliance API lacks both `status` and `review_date`. Saving an attestation without an end date also omits `review_date`. Recording an attestation for a control that had none, where `action` is `attested`, omits `previous_status`. A schema for `org_security_control_attestation_updated` activities should make these three fields optional and draw no distinction between an absent key and `null`.